Picking a 5.x model on Claude Platform that can reason before it replies leaves many options. They are `claude-haiku-5-5`, `claude-sonnet-5`, `claude-sonnet-5-5`, `claude-sonnet-5-6`, `claude-opus-5`, `claude-opus-5-5`, `claude-opus-5-6`, `claude-fable-5`, `claude-mythos-5`, `claude-fable-5-1`, `claude-mythos-5-1`, `claude-fable-5-2`, and `claude-mythos-5-2`. The model `claude-mythos-preview` qualifies as well. Each of them supports the feature named thinking.